**Q: If I type `/exit` while attached to a background session in Claude Code, does that kill the work it's doing?**

It doesn't. `/exit` behaves differently depending on where you are. Normally it exits the Claude Code CLI. When you are attached to a background session, it detaches you, and that session keeps running. So you can safely leave a long task in progress, but don't count on `/exit` to stop a background session. `/quit` is an alias of `/exit`, so it follows the same rule in both situations.